**Q: I'm new to the Claude API. Where do I send a conversation so that the model writes a reply, and can I include pictures?**

Send it to the Create a Message endpoint of the Claude Messages API:

```
POST /v1/messages
```

The request carries a structured list of input messages, and those messages can hold text content, image content or both, so pictures are allowed. From that list the model generates the next message in the conversation. A separate endpoint under the same path, `POST /v1/messages/count_tokens`, counts the tokens in a Message.